`budget_tokens` sets a fixed thinking budget in the Claude API, and its intended place is on models without adaptive thinking. Claude Haiku 4.5 (`claude-haiku-4-5-20251001`) and Claude Opus 4.5 (`claude-opus-4-5-20251101`) are such models: extended thinking is the only thinking mode they have. Requests to them keep the budget until the application moves to a model with adaptive thinking. Claude Opus 4.5 is itself a deprecated model, with a retirement date and a replacement listed under Model deprecations.